**Why Claude asks again about the same embedded sites**

A user allows an MCP App's embedded websites, starts a new conversation, and is asked once more. The same can happen after the developer adds an origin that this user has never seen listed. Developers of custom connectors, which users add to Claude by URL, should expect both cases. The practical response is to declare few origins and to change them rarely in `frameDomains`, the setting that names the sites a view embeds. Embedded sites reach custom connectors only in a limited set of organizations, and not in all conversations.